`StopReason` is the response field that a manual tool loop checks in the Claude API's Go SDK. A manual loop is one written by the developer in place of the beta tool runner. The tools in it are declared with `ToolParam`, the application's own code executes the calls that Claude requests, and the output goes back to the model in `tool_result` blocks.